Hana runs the platform team at a logistics company. Her team already operates an internal proxy that records the bodies of outgoing HTTP requests, and a developer asks her how to find out exactly what their Claude Agent SDK agent sent to the model during a confusing run.

That proxy can answer the question. Setting the `ANTHROPIC_BASE_URL` environment variable to the address of a proxy that logs request bodies routes Claude Code's requests through a gateway Hana controls, and the proxy's log then holds what Claude received. In the SDK, the variable is passed through the `env` option; in TypeScript, `env` replaces the inherited environment, so spread `process.env` into it.

The developer needs this because the SDK message stream excludes system reminders, the context Claude Code adds to the conversation. Without a proxy, setting `OTEL_LOG_RAW_API_BODIES` to `file:<dir>` is the other way to capture requests.